# How to publish Skill versions from a build pipeline

This procedure uploads a new version of a custom Agent Skill (a folder of instructions, scripts and resources for Claude) with the Python SDK. It targets the current Skills API on the Claude API, where requests omit the `skills-2025-10-02` beta header.

1. **Package the full file set.** A version is a complete snapshot. `SKILL.md` may sit at the root of the upload. The beta's rule that files sit in a top-level directory named after the Skill `name` applies only with the header, and stored paths are the same in both layouts.

2. **Create the version.**

   ```python
   from anthropic.lib import files_from_dir

   client = anthropic.Anthropic()

   new_version = client.skills.versions.create(
       skill_id="skill_01AbCdEfGhIjKlMnOpQrStUv",
       files=files_from_dir("financial_skill"),
   )
   print(new_version.id)
   ```

3. **Update what the pipeline expects back.** Current responses use the types `Skill`, `SkillVersion`, `DeletedSkill` and `DeletedSkillVersion` in place of the beta's per-operation types such as `CreateSkillResponse` and `GetSkillResponse`. A version has no `directory` field. In the beta that field only repeated the Skill `name`.

4. **Check who receives the upload.** Any Messages request whose `container` entry sets `version` to `"latest"`, or omits it, runs the new version immediately, whoever in the workspace uploaded it. That suits development environments. Production requests should be pinned to a version ID, which keeps pipeline runs from altering deployed behavior.

5. **Upload before removing.** A pipeline that replaces a version must create the new one first. Deleting a Skill's only version returns a 400 error on the current API, and the alternative is deleting the whole Skill. The beta accepted that delete and left the Skill without versions.